**Briefing: "Building with Claude on Google Cloud" at Code with Claude**

"Building with Claude on Google Cloud" was a session in the Code with Claude program, listed on claude.com. Its description opened with a one-line promise: "A live build from zero to deployed in thirty minutes." The format was therefore a working demonstration, in which an application would be started from nothing and deployed before the half hour ran out.

The application chosen for the demonstration was a feedback app. According to the session description, the build would span five roles and the full software lifecycle.

For tooling, the description named Claude and Google Cloud as the main pair. Three further components were listed alongside them: subagents, MCP servers and custom skills. Subagents are helper agents that take on delegated parts of a task. MCP servers connect a model to outside tools and data through the Model Context Protocol. Custom skills are packaged instructions written for a particular kind of work.

The audience was offered a way to check the outcome directly. The description told attendees, "You can test the finished app at the end of the session," so the deployed feedback app was meant to be usable by the time the session closed. The session's page on claude.com also carries a "Watch recording" prompt.